A physiotherapist runs his clinic's accounts in MYOB. His business overview from Claude shows revenue and overdue balances, but the line for money in the bank has no number, and he suspects a fault.

Nothing is broken. The business-pulse skill in Anthropic's Small Business plugin states that no cash balance exists in MYOB, so it tells Claude to leave the cash line as "not available from MYOB".

The other figures do have MYOB tools. For month-to-date revenue and the P&L (profit and loss) trend, the order of calls matters: Claude is told to resolve the financial year first with `myob_get_financial_year_dates`, and then use `myob_get_profit_loss`. Receivables and overdue amounts, meaning what the clinic's customers still owe, come from `myob_get_outstanding_customer_balances`. His overview can therefore carry revenue and receivables while the cash line keeps that fixed wording.